**Alert specification: notify the team when a Claude Tag domain entry opens up**

This alert reads Activity Feed events for Claude Tag. The Claude Tag API is in beta and available to Claude Enterprise organizations only, and the feed records changes only while the Compliance API is on.

*Inputs.* The alert watches `ccr_agent_proxy_rule_created` and `ccr_agent_proxy_rule_updated`. In these names, a proxy rule is either a domain entry or the hosts and paths that get a Bundle credential.

*Severity.* The event's `action` field sets the level. The three values come from the feed, and the severity labels are the team's own.

| Kind of entry | `action` | Team severity |
| --- | --- | --- |
| Allow entry | `allow` | High |
| Entry that requires approval | `require_approval` | Medium |
| Block entry | `deny` | Informational |

A filter written as `action == "block"` never matches a block entry, because the feed reports that kind of entry as `deny`.

*Port wording.* The message prints "all ports" when `ports` is empty, since an entry that matches every port lists none. An allow entry with empty `ports` is therefore broader than one that lists `443`. When `ports_truncated` is `true`, a long list was cut, and the message adds "partial list" so that nobody treats the printed ports as complete.

*Known limit.* If the organization uses a customer-managed encryption key, or couldn't be checked for one, rule events keep their IDs but leave out details of the change. Fields such as `hosts` and `methods` are then empty whatever changed. In that situation the alert skips the scope wording, prints the `rule_id`, and tells the recipient to read the domain entry.